**How do people settle on a tail size for keep-tail compaction on the Claude API? My instinct is that bigger is safer.**

A bigger tail costs you room. Keep-tail compaction, a beta feature enabled with the header `compact-2026-09-04`, replaces older turns with a summary and sends the most recent turns after it word for word. Those kept turns, the tail, are not shortened at all: each one goes back to Claude at full length. Every turn you add to the tail therefore reduces the space that compaction frees.

The choice weighs how much recent wording must survive verbatim against how much room you need back. No parameter sets the number, so you control it through where you cut the history. Anthropic's Python example uses `KEEP_TURNS = 2`.